**Block `rm` but keep the shell?**

*Python Agent SDK. I want shell access without deletes, even when running in `bypassPermissions`.*

Put a scoped rule in the `disallowed_tools` field of `ClaudeAgentOptions` (`list[str]`, default `[]`). The field takes two kinds of entries. A bare name such as `"Bash"` removes the tool from Claude's context. A scoped rule such as `"Bash(rm *)"` leaves the tool available and denies matching calls in every permission mode, including `bypassPermissions`.

```python
from claude_agent_sdk import ClaudeAgentOptions

options = ClaudeAgentOptions(
    disallowed_tools=["Bash(rm *)"],
)
```

The scoped rule applies to the command as written, so it denies calls whose text matches the pattern. If you want no shell use at all, list the bare `"Bash"` instead.